Before trimming the bill of a houseplant-care chatbot, its developer plans to replay a few hundred questions through the Claude API just to see where the tokens go. Those calls would cost money, and they may be unnecessary. If the chatbot already writes `response.usage` to a log on every request, the measurements are sitting on disk.

A representative day's worth of those entries is the sample to pull. From it come three numbers at zero API cost: the prompt-cache hit rate (visible through `cache_read_input_tokens` and `cache_creation_input_tokens`), the split between input and output tokens, and the spend on thinking tokens. Where responses carry `usage.output_tokens_details.thinking_tokens`, that field meters the third directly. Checking for such logs belongs ahead of any ranking built on estimates from the code.